A build pipeline that Santiago set up installs a Claude Code plugin from GitHub. It works on his laptop but fails on the CI runner, which has no SSH key for `github.com`. He is considering generating a key just for the runner.

No key is needed if the clone goes over HTTPS. Setting `CLAUDE_CODE_PLUGIN_PREFER_HTTPS` to `1` makes Claude Code clone GitHub `owner/repo` shorthand sources, those named by account and repository rather than a full URL, over HTTPS instead of SSH. It applies to plugin install and update, and to `/plugin marketplace add` and `update`.

Santiago sets it at the top of the pipeline script:

```bash
export CLAUDE_CODE_PLUGIN_PREFER_HTTPS=1
```

The same variable helps in containers or any other environment without a configured SSH key for `github.com`.